**Our script sleeps a fixed two seconds on any 429 from the Compliance API's Delete project endpoint. Good enough?**

A fixed sleep can be too short. When deleting a claude.ai project in the new projects experience returns 429, the `retry-after` value is the minimum: wait at least that many seconds, then repeat the call. Should the 429 come back again, back off, lengthening the wait between attempts.

Before any of that, check for an `x-should-retry: false` header, which means the call must not be repeated. Keep in mind that a 429 can arrive after some of the project's sessions are already deleted, and they stay deleted. Delete project requires a Claude Enterprise organization and a Compliance Access Key with `delete:compliance_user_data`.